One shared settings file gets copied to every server at a board-game publisher, and it contains the company's main Anthropic key. A new machine is about to join the fleet to run shell commands for a rules-testing agent.

That machine should get a different file. In a Claude Managed Agents self-hosted environment (`config.type: "self_hosted"`, in beta), bash, file operations and code execute on infrastructure you control, driven by a worker process. `ANTHROPIC_API_KEY` is scoped to the whole organization, and setting it on the worker host exposes it to the agent's tool calls.

The worker has its own credential for polling: the environment key, generated in the Console on the environment page and supplied as `ANTHROPIC_ENVIRONMENT_KEY`. Calls that do need `x-api-key`, such as the work-queue operations `stats` and `stop` under `client.beta.environments.work`, should be made from outside the worker host.